A chat that opens with "Hi, Claude" or with a general question gives a router no task to match to a model. In Claude Enterprise, such a chat usually begins on Claude Sonnet 5.5, and the model selection waits for a specific request, for instance analyzing data or drafting a document. Anthropic described this behavior on December 14, 2026 for its model router, Auto.